Five groups of numbered clauses make up the ad rules. The first deals with restricted categories such as alcohol and gambling, the second with claims and their substantiation, the third with creative quality, the fourth with audience safety, and the last with regional and channel requirements such as New Jersey and email. This is the layout of the sample ad creative policy for the made-up Northwind Media Network, found in the claude-cookbooks content moderation example that Anthropic publishes on GitHub.